`mentionPatterns` is a top-level key in `access.json`, the config file of the Telegram plugin for Claude Code. It holds an array of regular expressions, matched case-insensitively, and a message that matches any of them counts as a mention of the bot. In groups with `requireMention: true`, such a match is one of the bot's triggers, alongside a structured `@botusername` mention and a reply to one of its messages.

```jsonc
"mentionPatterns": ["^hey claude\\b"]
```